**Q: I keep a working copy of my prompt under `.claude/hillclimb/` and generate `change.patch` from there. It's the same content, so the path doesn't matter, right?**

The path matters. In eval hill-climbing for a Claude-powered app (the `/claude-api hillclimb` loop of change, rerun, compare), `vN/change.patch` is the record of what round N changed. The full report viewer also renders it in its diff drawer when you click a variant row in Summary.

Cut the patch against your real source paths, not the scratch copy under `.claude/hillclimb/`. Each hunk then reads as an edit you can apply directly to your repo. If the loop really is iterating on a temporary copy, the original file is the one to diff.